Halfway through getting Claude ready for her public library system, Elena is called into a meeting that will take the rest of the afternoon. She considers leaving the browser tab open overnight so she can find her way back to the setup screens.

She doesn't need to. Every step of the Claude for Government organization setup wizard offers **Continue later**, which lets the organization owner leave the wizard at that point. The way back is the banner in the organization admin portal, which reads **A few steps remain before your team can use Claude** and appears until setup is complete. Elena clicks **Continue later**, goes to her meeting, and the next morning clicks **Resume setup** in the banner. The wizard opens and shows her which items are already done.